`eligibility_list_id` names the version of Anthropic's eligibility list that you matched an end customer against when you mark them for zero data retention (ZDR) on the Claude API. The value of `efs_edc_20261119` in `policy_attestations` looks like this:

```json
{"type": "list", "eligibility_list_id": "elst_..."}
```

Anthropic can retire versions, and an ID from a retired one makes the update return `400`. Match that customer again, this time against the newest version, and mark them with the newest version's ID. The update uses the `platform-efs-attestation-2026-11-05` beta.